**The host is allowed, but Claude Desktop still can't connect**

Suppose the network team confirms that a managed server's host is permitted, yet Claude Desktop fails to reach it, opens no sign-in window, and `main.log` holds an HTML block page from the network. These facts are compatible, because the block can depend on the kind of connection and not only on its destination. A firewall or secure web gateway may have identified it as Model Context Protocol (MCP) traffic and refused it on that basis. The request to make is that MCP traffic to the server's host be allowed.